"I only edited the instructions, so why did nothing save?" asks an engineer at a veterinary clinic chain. She rewrote what Claude should say in the appointments Slack channel, ran an apply, and got `runner_pool_restricted`. The new text is nowhere to be found.

Her channel stores a restricted runner pool, and her `anthropic_beta_claude_tag_slack_channel` block never mentions `environment_id`. Terraform clears that setting when it is left out. In Claude Tag (beta, Claude Enterprise organizations only), an apply that would change or clear a restricted pool's ID fails, and none of that resource's changes are stored, so the instructions were dropped too.

Workspace resources follow the same rule. A first apply gets no exemption, and neither does an apply of `settings = {}`. Her fix is to set `environment_id` to the pool's `ccpool_` ID, which the channel's data source returns in `settings.environment_id`, and apply again.